Two needs shape an integration with Claude Managed Agents (beta): somewhere durable to record what the agent is, and a live channel for interacting with it. The durable record, covering model, system prompt, tools, MCP servers and skills, is the Agent config, which is created and persisted up front. The live channel, which accepts user messages and tool results from the developer and streams events back, is a Session that references that Agent.